# Decision Guide: Which Red Team Access Evidence Does Your Team Need?

Red Team Access is the tier of Anthropic's Cyber Verification Program (CVP) for authorized penetration testing and red teaming with Claude. It is open to organizations only, on Enterprise and API plans. Find your category below; matching one doesn't guarantee approval.

**Do you sell security testing?** A cybersecurity or penetration testing firm needs one of these, in the firm's own name: a CVE Numbering Authority listing, full membership in the Forum of Incident Response and Security Teams (FIRST), a recent CVE credit, or a testing accreditation such as CREST, CHECK, or FedRAMP 3PAO.

**Are you a smaller firm with none of those?** Provide all four:
- Business registration at least one year old
- Public information about your testing services
- At least two testers with offensive security certifications
- A redacted statement of work, test report, or client reference from the last 12 months

**Are you a government red team?** Provide:
- The team's name, lead, and approximate headcount
- Confirmation that someone with authority over the systems authorizes each test in advance
- One of: members with offensive security certifications (such as OSCP, GPEN, or CREST Registered Tester), public evidence of the team's work such as research or conference talks, or a redacted internal test report

**Are you an in-house red team?** Provide the three items listed for government teams, plus proof of your organization's security program: the cybersecurity section of the latest annual report, a current ISO/IEC 27001 certificate or SOC 2 Type II report, or a paid bug bounty program that has run at least 12 months. Critical infrastructure operators can also use a sector security obligation as that proof, and they need their sector registry listing as well.